An on-call engineer notices a mislabeled agent session and has only a terminal and AWS credentials in her environment variables. She wants to rename it without writing a program.

Claude Managed Agents on Amazon Bedrock (beta) accepts a curl call to the Update Session endpoint, signed with AWS Signature Version 4 (SigV4):

```bash
curl https://bedrock.$AWS_REGION.amazonaws.com/anthropic/v1/sessions/$SESSION_ID \
    -H 'Content-Type: application/json' \
    -H 'anthropic-version: 2026-10-21' \
    -H 'anthropic-beta: managed-agents-2026-04-01' \
    --aws-sigv4 "aws:amz:$AWS_REGION:bedrock" \
    --user "$AWS_ACCESS_KEY_ID:$AWS_SECRET_ACCESS_KEY" \
    -H "x-amz-security-token: $AWS_SESSION_TOKEN" \
    -d '{"title": "Claim 2291"}'
```

The `--aws-sigv4` option signs the request for the `bedrock` service in her region, `--user` supplies the access key pair, and the `x-amz-security-token` header carries the session token. `SESSION_ID` identifies the session to update. The title must be 1 to 500 characters. A 200 response returns the session object with `"title": "Claim 2291"`.